Adding seats on a self-serve Claude Enterprise plan paid by ACH bank transfer takes effect immediately. When the organization increases its seat count, Anthropic generates an invoice for the additional seats, and the new seats can be used right away. This differs from other ACH transactions on the plan: initial activation waits until Anthropic receives the payment, and credits bought with ACH wait until the payment settles.